After several acquisitions, an event-ticketing company has Claude code in nearly every language. Its platform lead guesses that "version 2 of everything" will put all teams on Claude API version `2026-10-21`. The numbers actually differ by language. These are the first releases that use it:

| Tool or language | Package | Version |
|---|---|---|
| CLI | `ant` | 2.0.0 |
| Python | `anthropic` | 2.0.0 |
| TypeScript | `@anthropic-ai/sdk` | 1.0.0 |
| C# | `Anthropic` | 13.0.0 |
| Go | `github.com/anthropics/anthropic-sdk-go/v2` | 2.0.0 |
| Java | `com.anthropic:anthropic-java` | 3.0.0 |
| PHP | `anthropic-ai/sdk` | 1.0.0 |
| Ruby | `anthropic` gem | 2.0.0 |

Each team upgrades to the release in its row, because an SDK's major version determines the API version its requests use. A team that calls a Claude model numbered 4.6 or lower on Amazon Bedrock stays on its current SDK version, since Bedrock offers `2026-10-21` only for Claude 4.7 and later models.